**Shell variable or settings key: which one Claude Code follows**

No single rule tells you whether a shell variable beats a Claude Code settings key. The precedence stack of managed, command line, project local, shared project and user settings has no level for environment variables, so each variable-and-key pair is settled separately. The `model` key shows both outcomes. For a fallback that takes effect only if no settings file sets `model`, use `ANTHROPIC_DEFAULT_MODEL`. To replace `model` whichever file sets it, export `ANTHROPIC_MODEL` before running `claude`.